`max_retries=0` is the setting that the Claude Cookbook notebook "Latency Optimization on the Claude API" passes when it creates its client with the Anthropic Python SDK (version 2.2.0 or later). The value turns off the SDK's retries. The notebook does this so that its own timing function, `timed_stream()`, can retry outside the timed window.

```python
import anthropic

# Retries are off so that timed_stream() can retry outside the timing.
client = anthropic.Anthropic(max_retries=0)
```